A simulated rocket ran out of fuel in orbit, was loaded with much more fuel, and then became too heavy to clear the atmosphere. That pattern played out over twelve to sixteen hours, with no result, in a personal test by Cursor's Nate Schmidt, who had connected a model to a programmable space-flight simulator. The one-line instruction was to build a rocket and land it on the moon. According to the customer story Anthropic published in July 2026, the model in that run was Claude Opus.